Five row types (`data_retention`, `provisioning_mode`, `string_list`, `integer`, and `boolean`) describe the enforced settings of an organization in Anthropic's Compliance API. Read a row's `type` to learn how its `value` is shaped, and its `name` to learn which setting it is. Those rows make up the `settings` list. Next to that list sit `organization_id` and an `api_keys` list, all inside the object that the effective organization settings endpoint labels `"type": "effective_organization_settings"`.